# Decision Guide: Linking Claude API Spans to Your Own OpenTelemetry Traces in Python

In OpenTelemetry, a span records one operation, and a trace is a set of spans related as parents and children. Claude API spans can be attached to the traces that your application already produces. The method depends on how your code reaches the API.

## You call the API through the Anthropic Python SDK

Make the SDK call while one of your own spans is active. The result has three levels: your span is outermost, the SDK span is inside it, and the API span is inside the SDK span. Get a tracer and open a span around the call. In this example, `client` is an `Anthropic` client and `session` is an existing session in the SDK's beta sessions API:

```python
from opentelemetry import trace

tracer = trace.get_tracer("my-service")

with tracer.start_as_current_span("summarize_issues"):
    client.beta.sessions.events.send(
        session.id,
        events=[{"type": "user.message", "content": [{"type": "text", "text": "Summarize the open issues"}]}],
    )
```

## You use raw HTTP or another client

Without the Anthropic SDK, your code passes the trace context itself. Trace context identifies the active span, and it travels in a request header called `traceparent`. Inject it into the headers dict that the request will carry:

```python
import os

from opentelemetry.trace.propagation.tracecontext import TraceContextTextMapPropagator

headers = {
    "x-api-key": os.environ["ANTHROPIC_API_KEY"],
    "anthropic-version": "2026-10-21",
    "content-type": "application/json",
}
TraceContextTextMapPropagator().inject(headers)
```

## Summary

| How you call Claude | What to do |
|---|---|
| Anthropic Python SDK | Wrap the call in `tracer.start_as_current_span(...)`. |
| Raw HTTP or another client | Run `TraceContextTextMapPropagator().inject(headers)` to add `traceparent` for the active span. |